**Plugins > Connectors in Claude Desktop for Claude for Government**

**Plugins > Connectors** is where the connectors provided by administrators appear in Claude Desktop for Claude for Government. Administrators are not the only origin of connectors: a plugin, which is a package that adds capabilities to Claude in a single step, can also declare connectors of its own. Whether those plugin-declared connectors connect depends on the settings that administrators choose.